**Is it a waste of time to write code for Claude's user profile enforcement webhooks today? Someone said they never fire.**

Your colleague is right that they don't fire. Delivery of `user_profile.enforcement_action_opened` and `user_profile.enforcement_action_resolved` isn't live, so Anthropic sends neither event. Both belong to organization webhooks, a beta feature of the Claude API in which Anthropic sends events about your organization to a URL that you register.

The preparation is still possible. You can register an endpoint that lists those two types, and you can write the handler against the documented event format. An endpoint that receives no user profile events is therefore behaving as expected for now, and the silence tells you nothing about whether Anthropic has restricted or banned any of your profiles.